**Isn't Claude's code execution tool billed from the first hour? We expect about 1,750 hours next month, and I want to check my math.**

It isn't. On the Claude API, each organization gets 1,550 free hours of the code execution tool every month, and the $0.05 per hour rate applies only after those are used up. The allowance is counted per organization.

For 1,750 hours, the first 1,550 cost nothing, and the remaining 200 cost 200 × $0.05 = $10.

One exception can lower that estimate. Code execution is free when it is used with the web search or web fetch tools, the server-side tools that let Claude search the web and retrieve page content. The hourly price is for other use.